**Q:** My first run of the `docker-memory/` demo from claude-quickstarts finished fine, but how can I tell the memory really survived once the container was gone?

**A:** Test it with a second Managed Agents session. Wait until the first container exits, create a new session that asks the agent what it remembers, and confirm the recall in that session's events:

```
ant beta:sessions:events list --session-id ...
```

You can also check on the server side by listing what the memory store holds:

```
ant beta:memory-stores:memories list --memory-store-id "$store" --view full
```

Here `$store` is the memory store's ID, read from `claude-lock.json` as the demo's README shows.